The Compliance API activity `workspace_member_spend_limit_created`, listed by `GET /v1/compliance/activities` when a per-member or workspace-default Claude Code spend limit is created, describes the limit with several fields. `limit_action` is a string giving the action taken when the limit is reached, `limit_usd` is a number, and `workspace_id` is the tagged ID of the workspace. All three are optional and may be null.